**Q: Design pages or Word files: how does the K-12 lesson plan skill decide?**

Step 5b of Anthropic's `k12-lesson-plan-creation` skill has Claude check whether its artifact tool can create an artifact from a published type and, if it can, look at the tool's type list. Claude takes the first case that applies and reads that case's file:

- If **Design** is in the type list, it reads `rendering/claude-artifact.md`.
- If Design isn't listed, or there is no such tool, it reads `rendering/docx.md`.

The first path produces Claude Docs and Design pages, and the second produces Word documents. Either way, every document is made in the same turn.